`builder` is the Write-holder among the leaf workers (subordinate workers) of the Model Builder managed-agent template in Anthropic's anthropics/financial-services repository, meaning no other worker has the `Write` tool. Its toolset is `Read`, `Write`, `Edit` and sandboxed `Bash`, and it has no connectors. The financial model that it produces is written to `./out/model.xlsx`.